**Anthropic Python SDK 0.115.0 and 0.118.0: Managed Agents additions**

Version 0.115.0 of the Anthropic Python SDK (2026-06-30) added several Claude Managed Agents features: event delta streaming, agent overrides, reverse pagination, vault credential injection scoping, and agent and deployment webhook events. Version 0.118.0 (2026-07-22) continued with Managed Agents model effort, initial session events and threads delta streaming.